**Q: I named a Claude Code session with `/rename`. I should be able to resume it by that title from `claude -p`, correct? Also, will a typo in a hook event name wreck my settings?**

Correct on the first point. Claude Code 2.1.101 improved this command to accept session titles set with `/rename` or `--name`:

```bash
claude -p --resume <name>
```

On the second, 2.1.101 also made settings more resilient. An unrecognized hook event name in `settings.json` no longer causes the entire file to be ignored, which is what happened in earlier versions.